`/v1/organizations/service_accounts/{service_account_id}` is the Claude API path for one specific service account, identified by the `service_account_id` path parameter. Get Service Account retrieves it with `GET`, and Update Service Account changes it with `POST`.

```
GET /v1/organizations/service_accounts/{service_account_id}
POST /v1/organizations/service_accounts/{service_account_id}
```

An OAuth access token with the `org:admin` scope is required for both, and Admin API keys are not accepted.